An entire iPhone app, built for a client on a Friday using just screenshots, serves as an illustration of rapid application development with Claude in one of Anthropic's customer case studies. The claim belongs to Nicole Hedley, co-founder of the software development company Headstart, who called the experience "absolutely mind blowing." Her company went all-in on Claude after Claude 3.5 Sonnet was released.